**Q: Claude on my iPhone drafted an email without asking for Mail access. I assumed it had to get into my inbox to do that. Is it reading my messages?**

It isn't. Claude for iOS does not read existing messages or emails; it only creates new content. You saw no permission prompt because drafting messages and emails requires no permissions at all. The feature uses your device's built-in sharing system. Claude prepares the draft and shows a preview card in the conversation, and tapping the card opens it in Messages, Mail, or a supported third-party app such as WhatsApp. You review the pre-filled content there, change anything you like, and send it as you normally would.